Advanced threat detection open to all security professionals, rather than only seasoned experts, was the goal behind Stairwell's plan to expand Claude's capabilities across its platform, as reported in Anthropic's case study. The plan appeared alongside a prediction that attack numbers are "only going to go up" and that defenses "have to get faster, automated, and better," made by Stairwell's VP of Engineering, Ben Smith.